Accumulated depreciation is the one asset row written in parentheses, marking it as negative, in the balance sheet Claude is told to build for an equity research model. It stands between the gross and net lines for PP&E (property, plant and equipment). Three more rows, for intangible assets, goodwill and other non-current assets, come before the non-current subtotal, and Total Assets is stated right after that subtotal. These rows form the non-current assets block of the Step 6 template in Task 2 of the initiating-coverage skill, found in Anthropic's anthropics/financial-services repository under the equity-research plugin.